In tres-rollup-review, a skill of the TRES Finance plugin for Claude Code, a `subTransactionCount` of 0 from the rule preview has a fixed consequence. In Mode A, the pre-create gate for candidate rules, the verdict is DROP. In Mode B, the standalone review of submitted or pending rules, it is a blocking flag. The finding reads "matches 0 sub-txs as configured", and Claude is told to name the filters that zero it out. Common culprits are `minAmount > maxAmount`, an identifier on the wrong direction, or an inverted date range.